Wholesale orders at a bakery go through a `place_standing_order` function whose weekday-by-weekday quantities are explained with sample inputs. The developer is about to hide rarely used functions until needed and fears the samples will be lost, so she starts pasting them into the system prompt.

The pasting can stop. On the Claude API, the samples are tool use examples, held in a tool's `input_examples`, and they work with the tool search tool. Mark the tool `defer_loading: true` and leave its examples in place. When Claude discovers the deferred tool through search, the API expands the `input_examples` along with the definition, so a model such as `claude-sonnet-5` receives both at that moment. The full definition still has to be sent in the `tools` array on every request, and the search tool itself must not be deferred.